**Do Gumloop agents only run when I start them by hand?**

No. Gumloop, an AI agent platform listed on the Claude Marketplace, describes its agents as "Always on and proactive." According to the listing, agents run in the cloud and can be set off in two ways: on a schedule, or when something happens in your apps. The first is driven by time, and the second by an event in software you use. The listing adds that agents can be brought into team chats and channels.